A junior attorney opens a new client file, types in the client and the opposing party, and assumes the software will warn him if the firm already acts for the other side. It won't. The matter-workspace skill of the employment-legal plugin, in Anthropic's claude-for-legal repository, lists running a conflicts check among the things it does not do. Its position is that conflicts are the practitioner's or firm's job. The intake interview behind `/employment-legal:matter-workspace new <slug>` does ask for the client, the counterparty and related matters, but it captures what the user declares. The skill describes itself as a thin file-management layer that keeps one matter's context from leaking into another. The attorney needs to handle the conflicts question himself or through his firm.